During code review on a recipe recommendation service, a lead engineer notices that model names are typed as quoted text in a dozen Java files. The team copied the habit from one early commit. Nobody gets editor suggestions for the names, and nothing in the code flags a model as deprecated.

The Anthropic Java SDK's well-typed constants, such as `Model.CLAUDE_OPUS_5`, are the preferred form. They give auto-complete and deprecation warnings, which is what this team is missing.

```java
import com.anthropic.models.messages.MessageCreateParams;
import com.anthropic.models.messages.Model;

MessageCreateParams params = MessageCreateParams.builder()
    .model(Model.CLAUDE_OPUS_5)
    .maxTokens(1024L)
    .addUserMessage("Suggest a dinner with lentils")
    .build();
```

Passing a plain string to `.model(...)`, or calling the factory method `Model.of(...)`, still has a purpose. Those forms are primarily for an undocumented or not yet supported value, during the wait for an SDK release that includes it.